**The `env` key in `claude_desktop_config.json`**

The `env` key in a server's entry under `mcpServers` in Claude Desktop's `claude_desktop_config.json` overrides default environment variables or provides new ones to a Model Context Protocol (MCP) server. It matters because servers launched over stdio automatically inherit only a limited subset of environment variables, and the exact set depends on the platform.

```json
{
  "mcpServers": {
    "myserver": {
      "command": "mcp-server-myapp",
      "env": {
        "MYAPP_API_KEY": "some_key"
      }
    }
  }
}
```